**Q: My coworker swears she shared a plugin and a skill with me in Claude, but I've been scrolling through the directory and neither is there. Did the share fail?**

You're probably looking in the wrong place. Skills and plugins that a colleague shares with you directly don't appear in Claude's directory, the browsable collection of skills, connectors and plugins. They go straight to your skills list instead.

For the plugin, open Customize > Plugins and look under "Shared with you," which is where plugins shared directly by a colleague are listed. Direct sharing differs from publishing: on Team and Enterprise plans, the directory shows the skills and plugins published to your organization.